The lead-finder skill in Anthropic's Small Business plugin tells Claude to show each lead's rank and the reason for it, and to leave out the arithmetic. Owners, its scoring guide says, want to know why a company is number three and do not want a weighted formula. The guide's illustrative good entry supplies rank, size, distance, a dated trigger, vendor reviews and a verified contact:

```
3. Ridgeline Property Group — 6 buildings, 18 miles out.
   Filed a permit for a 7th on Mar 14. Their current HVAC vendor has
   three 2-star reviews this quarter. Contact: Dana Whitfield, Facilities
   Director, direct line verified.
```